**Questions and Answers on the Atlan Plugin for Claude Code**

**What is it?**
Atlan is a data catalog plugin that appears in the Claude plugin marketplace. It connects Claude Code to a user's Atlan data catalog.

**What does a user do with it?**
The marketplace listing names four activities: searching, exploring, governing and managing data assets. All four are carried out through natural language.

**Can it handle data quality rules?**
Yes. A data quality rule is a check applied to data, and the plugin can create such rules, schedule them and manage them. The listing counts this work among the plugin's core capabilities.

**Can it execute SQL?**
It can only when the relevant tool is available. SQL execution is one of three additional tools that depend on tenant feature flags.

**Which other tools depend on those flags?**
Structured asset search and DSL-based querying are the other two. Like SQL execution, they are available only via tenant feature flags.

**Does all searching require a feature flag?**
No. The plugin has two kinds of search. Semantic search across the catalog is listed as a core capability, while structured asset search is a separate tool in the feature-flagged group.

**Does the user need to supply credentials such as an API key?**
No API keys are required. The plugin is powered by the Atlan MCP server, and authentication uses OAuth 2.1.